**Before I add it, I'd like a sense of scale. How many tools does the AfterShip Channels for TikTok Shop plugin give Claude, and what ground do they cover?**

Its Claude marketplace listing names 24 tools. Judging by their names, they span ten areas: account checks, stores, products, listings, orders, shop performance, affiliate setup, creators, samples and outreach. A few examples show the range. `check-billing-plan` is an account check, `get-orders` and `get-tiktok-shop-performance` sit on the commerce side, and `enable-affiliate-store`, `search-creators`, `get-samples` and `get-outreaches` belong to the affiliate side of AfterShip Channels for TikTok Shop.